# How to Pick Scopes for Zoom Contact Center Operating Hours

These steps follow the granular OAuth scopes reference in the Zoom plugin for Claude (repository `anthropics/knowledge-work-plugins`), which lists the scope for each Zoom API endpoint. Its Operating Hours table covers business hours and closure sets, and its Queues table covers the hours of an individual queue.

**Step 1: Cover business hours.** Creating, getting, updating and deleting them use the `business_hour` resource, so creation needs `contact_center:write:business_hour:admin`. Add `contact_center:read:list_business_hours:admin` to list them.

**Step 2: Cover closure sets.** The same four operations use `closure_hour`; creating a set needs `contact_center:write:closure_hour:admin`. Closures are listed with `contact_center:read:list_closure_hours:admin`.

**Step 3: Add scopes for related queues and flows.**

| | Queues | Flows |
|---|---|---|
| Business hours | `contact_center:read:business_hours_queue:admin` | `contact_center:read:business_hours_flow:admin` |
| Closures | `contact_center:read:closure_hour_queue:admin` | `contact_center:read:clousre_hour_flow:admin` |

The `clousre` spelling in the last cell is how the reference prints that scope.

**Step 4: Find the queue.** Listing queues requires `contact_center:read:list_queues:admin`. Getting one queue requires `contact_center:read:queue:admin`, a scope that also covers listing queue templates and listing a queue's scheduled callbacks availability. If the queue does not exist yet, `contact_center:write:queue:admin` creates it; that scope also serves batch creation with a template and scheduling a callback on a queue.

**Step 5: Read and change the queue's hours.** Fetch them with `contact_center:read:queue_operating_hours:admin`. To update them, choose `contact_center:patch:queue_operating_hours:admin`, whose action is `patch` and not `update`.